Small landlords use a bookkeeping helper that fetches water and electricity bills from utility websites. Sometimes the agent knows what it wants, such as the download link. At other times it lands on an unfamiliar page and needs to learn the layout.

The browser use tool (`browser_toolset_20260801`) on the Claude API has a member for each need. To locate something by description, a supported model such as `claude-sonnet-5` calls `find` with a natural-language `query`:

```json
{ "query": "search field" }
```

To see the structure, it calls `read_page`, which returns the accessibility tree as text. Both results tag elements in the same format, with references like `[ref_2]`, which later calls such as `left_click` can target. The application's own browser code produces both results. For logged-in sessions, a dedicated low-privilege account is advised, and page content is untrusted input.